Cutting a 14-page brief to 6 pages, finding why a VLOOKUP returns #N/A, normalizing mixed dates to YYYY-MM-DD, adding a chart of revenue by quarter, splitting a text-heavy slide in two, and restyling a deck to match its title slide are all tasks for one tool. It covers writing and restructuring in Docs, modeling, formulas, and data cleanup in Sheets, and slide creation and polish in Slides. That tool is Claude for Google Workspace, in beta for Pro, Max, Ultra, Team, and Enterprise plans.